**Briefing: three audiences for the ToolUniverse integration in Claude**

ToolUniverse exists to build AI scientists and AI agents for science. Working with researchers, they propose hypotheses, shape them into executable research plans, run scientific tools and continually update the analysis, which sets them apart from systems that deliver a single summary and stop. Claude reaches ToolUniverse through a desktop extension in the Claude Desktop App. What that offers depends on who is using it.

A **university lab or individual research scientist** gains speed in generating hypotheses and automation for literature reviews. Complex multi-database analyses are within scope, and so is scaling research capabilities to emerging experimental platforms and AI-human collaboration platforms.

For a **pharmaceutical or biotech company**, the uses follow the drug development pipeline, which the integration can streamline. Target identification can be enhanced, compound design and optimization improved, and drugs screened virtually. Report generation can be accelerated, as can target assessment, de-risking and validation.

A **healthcare organization** applies it closer to patients. The listed uses are precision medicine initiatives, pharmacogenomics research, better patient stratification strategies, and clinical trial design and optimization with patient selection. Extracting prognostic and predictive biomarkers from multimodal healthcare datasets belongs here too.

A quick way to place a request is by its object. Papers and hypotheses match the academic uses, targets and compounds match the pharmaceutical uses, and patients, trials and biomarkers match the healthcare uses.